Part 1 of the cold-start interview in Anthropic's employment-legal plugin (claude-for-legal repository) is called "The footprint" and is budgeted at 2-3 minutes. It opens by asking what the company does, which the skill describes as "the single most important context," since a SaaS vendor's playbook, a hardware distributor's and a services firm's are completely different. The user need not type a description: a link to the company website, its "about" page, its Wikipedia article or its latest 10-K will do. A one-sentence answer also works, covering what is sold, to whom, and how (direct sales, channel, marketplace or subscription).